**Q: My Agent SDK Workshop demo won't start and I can't tell why. Should I delete everything and clone again?**

Run the setup check before anything else:

```bash
./workshop check
```

On Windows, the command is `python workshop check`. In the Agent SDK Workshop, which is built on the Claude Agent SDK for Python, this command verifies three things: your Python version (3.10 or later is required), your Anthropic API key and the SDK. It is intended to be run before you start the exercises, and it is also the first step when something breaks, because it catches most setup issues. If the problem remains after the check, look at the troubleshooting guide and then the FAQ in the repository's `docs/` directory.